A team building a crop-monitoring agent wrote its own polling loop instead of using the supplied helpers, yet the liveness alert keeps firing as though nothing were running.

The alert reads `workers_polling` from the work queue statistics of Claude Managed Agents (beta), which counts self-hosted workers that polled in the last 30 seconds. With the Python SDK:

```python
import os

import anthropic

client = anthropic.Anthropic()

stats = client.beta.environments.work.stats(os.environ["ANTHROPIC_ENVIRONMENT_ID"])
print(stats.workers_polling)
```

Run this outside the worker host with your organization API key. When the value stays at 0, check each case that applies. A worker you wrote must send the `Anthropic-Worker-ID` header when polling for work, because only workers sending that header are counted. A worker that uses an environment key needs both `ANTHROPIC_ENVIRONMENT_KEY` and `ANTHROPIC_ENVIRONMENT_ID` set on its host.